Amara's speech recognition code expects sound at 16,000 samples per second. She counted down the list of Zoom's rates, saw that hers was second, entered `2`, and now wonders why the audio doesn't match.

The list is numbered from zero. In Zoom RTMS, which sends meeting media from a server to a client, the `AUDIO_SAMPLE_RATE` enum starts at 0, as the RTMS data types reference in the Zoom plugin for Claude (anthropics/knowledge-work-plugins) shows:

```
0  SR_8K    8000 Hz
1  SR_16K   16000 Hz
2  SR_32K   32000 Hz
3  SR_48K   48000 Hz
```

By entering `2`, Amara chose `SR_32K`, or 32000 Hz. The value she needs is `1`, `SR_16K`. In this enum 0 is a real rate, 8000 Hz, whereas several other RTMS enums use 0 for `UNDEFINED`. The highest rate is 48000 Hz, at value 3.